Nadia, a game developer, has a `.claude` directory that finally works well. She keeps postponing sharing it with the studio because she expects to convert every file into a new format.

Packaging it as a Claude Code plugin, a single installable unit, needs no rewriting. She copies the pieces of her `.claude` directory into the plugin's own folder, laid out like this example:

```text
svg-splitter-review/
├── .claude-plugin/plugin.json
├── skills/<skill-name>/SKILL.md
├── agents/<agent-name>.md
├── hooks/hooks.json
└── .mcp.json
```

Claude Code discovers the components by directory convention. The file `.claude-plugin/plugin.json` is the manifest, and it is optional. Hooks are the one piece that leaves `settings.json`: Nadia copies the `hooks` object into `hooks/hooks.json`. When the plugin works, she deletes the originals from `.claude` and removes that object from `settings.json`, because each hook runs twice until she does.